An integration engineer named Priya is configuring her company's workflow tool to fetch Claude Academy course progress for a Claude Enterprise organization. The tool has a form for request headers. She has filled in the authorization line and wants to know what to put for the API version.

The request she is building is List Academy Enrollments, a beta Claude API endpoint at `GET /v1/organizations/academy/enrollments`. Its `anthropic-version` header is an optional string, and the example request sets it to `2026-10-21`. Priya can mirror this call in her form:

```bash
curl https://api.anthropic.com/v1/organizations/academy/enrollments \
    -H 'anthropic-version: 2026-10-21' \
    -H "Authorization: Bearer $ANTHROPIC_API_KEY"
```

The bearer token must be an Admin API key with the `read:academy` scope. The endpoint serves Claude Enterprise organizations only, excluding Claude Platform (Claude Console) organizations and those with HIPAA readiness enabled.